**A colleague described certificate setup for Claude Enterprise MCP tunnels as "automatic or manual." Is it really just those two?**

There are three options, and the middle one is a mix. They differ in how much certificate work you leave to the setup component of the tunnel stack.

- **Setup token:** the setup component creates and adds the certificate authority (CA), and it issues and renews the server certificate.
- **Your own CA:** you create the CA and an Owner adds it in claude.ai, while the setup component still issues and renews the server certificate.
- **Your own server certificate:** you create the CA, an Owner adds it, and you issue and renew the server certificate yourself.

Replacing the CA in time for its expiry falls to you under all three.